"An assistant, not a replacement" is how CTO Owen Morgan described the relationship between his company's product and the UK teachers who use it. In practice this means the final decision always rests with the teacher, who may change any AI-generated content or feedback before students see it. The product he was describing is Dolly, which uses Claude in Amazon Bedrock to grade assignments and generate lesson content.